Labeling a transcript with its chat title, user and link needs no separate lookup once a Claude Enterprise chat's messages are fetched from the Claude Compliance API. The documented example puts the title in `name`, the person in `user` (with `id` and `email_address`) and the claude.ai URL in `href`. It also shows `id`, the timestamps `created_at`, `updated_at` and `deleted_at`, plus `model`, `organization_uuid`, `project_id` and a `tags` object. All of this metadata sits beside `chat_messages` in the Get chat messages response.